The prefix check of preserved thinking reaches token counting on the Claude API, not only Messages requests. A thinking block fails the check if something before it changed after Claude produced it, or if a thinking block between others was left out or moved. A request to count that conversation's tokens can then get the same 400 error as a Messages request:

```text
messages.1.content.0: Invalid `signature` in `thinking` block. The block is bound to a different conversation. Remove the block, or set `thinking.block_binding.prefix_mismatch_behavior` to "drop_block".
```

Here "a different conversation" refers to different content before the block, since sessions and users aren't compared.